FY2023 revenue and LTM (last twelve months) EBITDA cover different periods, so a tear sheet showing both must label them distinctly. In the same way, a stock price or market cap should carry an "as of" date, and financial figures are tied to a stated fiscal year end or reporting period, since a fiscal year can't be assumed to match the calendar year. Claude takes these requirements from the Data Integrity Rules of the tear-sheet skill, which ships in the S&P Global plugin in the anthropics/financial-services repository.